Ruth runs a bakery and likes a tidy account. Her Claude workspace for recipes and supplier notes now exists on the new version of projects (beta), she works only there, and the original looks like a leftover duplicate. She is about to delete it.

She should leave it alone. When a Claude project has gone to the new version, the original project needs to be kept even by someone who plans to use only the new one. Deleting the original permanently deletes its chats, and those chats disappear from the new project too.

For Ruth, that would mean losing her earlier conversations about sourdough timings and flour suppliers in both places, with the deletion being permanent. The safe course takes no effort: she continues working in the new project and leaves the original project undeleted.